A customer tells a support engineer that scheduling a Zoom call failed yesterday afternoon. The logs hold only bare messages, with no sign of who was affected or which request broke.

Logging errors with context is one of the practices recommended in the common-errors reference of the partner-built Zoom plugin for Claude. Its `logApiError(error, context)` example records an ISO timestamp and the error's status, code and message, together with the endpoint, method and userId of the call. The entry is printed as JSON, and a commented-out line marks where it could be sent to a monitoring service. Entries like these let the engineer match a complaint to a time, user and endpoint.

```javascript
function logApiError(error, context) {
  const logEntry = {
    timestamp: new Date().toISOString(),
    status: error.status,
    code: error.code,
    message: error.message,
    context: {
      endpoint: context.endpoint,
      method: context.method,
      userId: context.userId
    }
  };
  
  console.error('API Error:', JSON.stringify(logEntry, null, 2));
  
  // Send to monitoring service
  // monitoring.track(logEntry);
}
```